**Onboarding letter: inheriting a Python script that still calls Claude Opus 4.1**

Welcome to the team. Your first task is to move our Messages API script, written with the Python SDK, from Claude Opus 4.1 to Claude Opus 5.6. These notes cover its tools and its size handling.

Begin with the text editor tool. Claude Opus 5.6 takes one version of it, `text_editor_20250728`, and that version is declared under a different name:

```python
# Before
tools = [{"type": "text_editor_20250124", "name": "str_replace_editor"}]

# After
tools = [{"type": "text_editor_20250728", "name": "str_replace_based_edit_tool"}]
```

While you are in that file, delete whatever uses the `undo_edit` command.

The script also declares the code execution tool as `code_execution_20250522`. Upgrading it to `code_execution_20260521` is worth considering, so treat it as a suggestion to evaluate. The text editor change leaves you no such choice.

Next, look at how we detect oversized work. The `max_tokens` parameter caps the output of a request. Claude Opus 4.1 returns a 400 error when input plus `max_tokens` is larger than the context window, unless the request carries the `model-context-window-exceeded-2025-08-26` beta header. We never sent that header, so our script only catches the error. Claude Opus 5.6 lets the same request through as long as the input fits, and a response that fills the window ends with the stop reason `model_context_window_exceeded`. Add a branch for it:

```python
response = client.messages.create(...)

if response.stop_reason == "model_context_window_exceeded":
    # Handle context window limit appropriately
    pass
```

Replace `pass` with whatever the script should do with an answer that ran out of room.